While reviewing a screen recording from a team demo, Priya, an infrastructure lead at a logistics firm, notices that the credential her build host uses to register for Claude Code work was visible for a few seconds.

That credential is the environment secret of a Claude Code self-hosted environment, a public beta feature on Team and Enterprise plans that runs cloud sessions on infrastructure the organization operates. The admin UI labels it an environment key. Three situations call for replacing it: it may have leaked, it has been lost, or it is being rotated.

The situations are not handled alike. A lost secret or a planned rotation follows the ordinary path, in which an Owner issues a new key and later revokes the old one. Priya's case is a possible leak, so she should follow the steps for a suspected compromise in the Claude Code "Deploy to production" guide.